After a trade show, a software vendor's inbox fills with notes like "John Smith (john@example.com) is interested in our Enterprise plan and wants to schedule a demo for next Tuesday at 2pm." The developer wants four fields per note and is unsure how to describe them to Claude.

Structured outputs on the Claude API make the response follow a JSON schema placed in `output_config.format`. A typical schema is an object with typed `properties`, every property named in `required`, and `additionalProperties` set to `false`.

```json
"output_config": {
  "format": {
    "type": "json_schema",
    "schema": {
      "type": "object",
      "properties": {
        "name": {"type": "string"},
        "email": {"type": "string"},
        "plan_interest": {"type": "string"},
        "demo_requested": {"type": "boolean"}
      },
      "required": ["name", "email", "plan_interest", "demo_requested"],
      "additionalProperties": false
    }
  }
}
```

Asked to extract the key information from that email, `claude-opus-5-6` returns JSON such as this, with three strings and one boolean:

```json
{"name":"John Smith","email":"john@example.com","plan_interest":"Enterprise","demo_requested":true}
```